Hannah leads a small team that hosts a fundraising database online. She wants donors' totals shown as an interactive panel in chat and asks how the panel's code travels from her server to the user's screen.

The `build-mcp-app` skill in Anthropic's `mcp-server-dev` plugin calls her setup a remote MCP app and describes it as the most common deployment shape. It is a hosted streamable-HTTP server that serves widget templates (the HTML and JavaScript of each interactive component) as resources, and tool results reference those resources.

The sequence has two round trips. The Claude host sends `tools/call` and receives a result with a widget reference. It then sends `resources/read` and receives the template. The host renders that template in an iframe sandbox and brokers the messages between the widget and Claude. Hannah's server supplies data and templates, and the host handles rendering.